Fetching a fax log's details and downloading the fax file are separate Zoom Phone operations with different granular OAuth scopes. "Get fax log details" uses the `list_fax_log` resource, as `phone:read:list_fax_log:admin` or `phone:read:list_fax_log:master`. In the scopes table of the partner-built Zoom plugin for Claude (anthropics/knowledge-work-plugins), the `fax_log` resource goes with "Download fax file", which takes `phone:read:fax_log:admin`, `phone:read:fax_log:master` or plain `phone:read:fax_log`.